**Nobody starts agent runs here overnight, yet our self-hosted Claude Managed Agents poller sits there looping. Is there an on-demand option?**

There is: the webhook-triggered worker. Instead of a process that polls around the clock, you write a handler that wakes when the `session.status_run_started` event fires and begins polling at that point. The idle poller goes away.

Check two requirements before switching. First, you must host a webhook endpoint that Anthropic can reach, which always-on polling doesn't need. Second, webhook triggering is available only in the SDK workers for Python, TypeScript, and Go. If your current poller is the `ant` CLI worker, you have to move to an SDK worker, because the CLI doesn't support this mode. Self-hosted workers for Managed Agents are in beta.